A freelance designer named Tomás has three tasks this week for a client's app: review the whole component library, write up the tooltip, and propose a new file upload element. He wonders whether one command in Anthropic's Design plugin can cover all three.

The plugin's design-system skill has a mode for each, chosen by the first word after the slash command. Its argument hint reads "[audit | document | extend] <component or system>".

```
/design-system audit                    # Full system audit
/design-system document [component]     # Document a component
/design-system extend [pattern]         # Design a new component or pattern
```

For the library review, Tomás runs `audit`, which covers the full system. For the tooltip he runs `document` followed by the component's name. For the upload element he runs `extend` followed by the pattern's name, because that mode designs a new component or pattern.